**What a `chan_` ID means, and why not to rely on it**

`chan_` starts the ID of a project in claude.ai's new projects experience, where one ongoing conversation replaces the bundle of chats found in a classic project. Classic project IDs start with `claude_proj_`. In the Claude Enterprise Compliance API, these IDs are opaque strings, so code should pass them along without parsing the prefix. Each chat, file, and project endpoint that reads a project by ID takes either form. To learn a project's kind, read `is_coordinated`.